While inheriting a colleague's Zoom chat code, Andre notices that one function updates a channel through a short URL and another does it through a longer URL containing a user ID. He suspects that one of them is a typo.

Both are valid. The Zoom plugin's Team Chat reference in anthropics/knowledge-work-plugins shows that the Zoom Team Chat API has two sets of paths for a single channel, filed under different tags (categories of operations):

```
/chat/channels/{channelId}
/chat/users/{userId}/channels/{channelId}
```

The short path belongs to the Chat Channels tag, with GET (`getUserLevelChannel`), PATCH (`updateUserLevelChannel`) and DELETE (`deleteUserLevelChannel`). The longer path belongs to Chat Channels (Account-level), with the same three methods named `getChannel`, `updateChannel` and `deleteChannel`. Since scopes are defined per operation, the reference advises checking each operation's API Hub page for the exact scopes.